**Staircase walk: path, cell count and savings**

The staircase walk starts at the top-left corner of a grid of Claude model tiers (rows) and effort notches (columns) and moves monotonically along the boundary of acceptable quality. It needs roughly (tiers + effort notches) cells where a complete sweep needs (tiers × effort notches), and the cells left untested are the expensive corner. When the eval is cheap, the dollar savings are small and the main benefit is discipline that can be pre-registered. One measured program's full grid cost about $20 all-in.